# Two AWS targets, two provider blocks: `aws` versus `bedrock`

Two of the three cloud values that the Anthropic Terraform provider accepts in `platform` run on AWS, which makes them easy to confuse. `"aws"` selects Claude Platform on AWS, and `"bedrock"` selects Claude Managed Agents on Amazon Bedrock. The third value, `"google_cloud"`, selects Claude Models on Google Cloud (Anthropic managed).

| | `platform = "aws"` | `platform = "bedrock"` |
|---|---|---|
| `aws_region` | Required | Required, and must be a region where Claude Managed Agents is available |
| `aws_account_id` | Required | Required |
| `workspace_id` | Required | Optional, defaults to `default` |
| What `workspace_id` names | A workspace | An Amazon Bedrock project |

A complete block for Claude Platform on AWS has four arguments:

```hcl
provider "anthropic" {
  platform       = "aws"
  aws_region     = "us-west-2"
  aws_account_id = "123456789012"
  workspace_id   = "wrkspc_01AbCdEf23GhIj"
}
```

The smallest block for Claude Managed Agents on Amazon Bedrock has three, and it uses the `default` project:

```hcl
provider "anthropic" {
  platform       = "bedrock"
  aws_region     = "us-east-1"
  aws_account_id = "123456789012"
}
```

To target another Bedrock project, add a `workspace_id` that starts with `proj_`. That project has to come from somewhere else, because the provider creates neither Amazon Bedrock projects nor IAM roles. It also accepts the value without verifying that such a project exists.

Request signing works the same way on both. The provider takes AWS credentials from the default AWS credential provider chain, or from the AWS profile named in `aws_profile`. If those credentials belong to any account other than the one in `aws_account_id`, the provider stops. On Claude Platform on AWS, the credentials additionally need the IAM policy permissions that the platform requires.